The AI Route Planner is a Badger AI feature of the Badger Maps field sales platform. According to the Badger Maps (Standard) listing in the Claude marketplace, it analyzes a rep's accounts and builds the rep's entire week automatically. Stops are prioritized by three factors: last visit date, follow-up status and opportunity size. The resulting plan is arranged around the meetings already in the rep's calendar. Badger Maps heads its description of the feature "Your optimal week, built automatically."